A third-party app's Claude requests can be refused for hitting either of two ceilings: the monthly limit for that app, or the monthly limit of the whole Claude Console organization under Spend limits. The first ceiling belongs to linked billing, a beta feature, and is configured on the Linked platforms page, where Console labels it a spend cap. It comes from the app's own page if a value is set there, and otherwise from the default limit. A default of $100, for example, gives each linked app its own $100 limit, not one pool.